**I assumed every Claude model lets you disable thinking with the same setting. Is that wrong?**

Yes, support varies by model on the Claude API. Some models accept a setting that turns thinking off entirely, or one that turns off only up-front thinking (the reasoning done before the reply starts). Where such a setting is accepted, it may be accepted only at some effort levels, effort being the control for how many tokens the model spends. Other models reject the setting. Before planning a latency change around it, look up two things for the exact model you call: whether it accepts the setting, and at which effort levels.